**Q: Is serving custom tools from a self-hosted sandbox generally available yet? And does it have a beta header of its own?**

It is still in beta, and the header is the one for Claude Managed Agents, the product this feature belongs to:

```
managed-agents-2026-04-01
```

Both the Claude API and Claude Platform on AWS offer it, with beta status on each.

The feature lets the worker in your self-hosted sandbox run custom tools, which are tools implemented in your own code. The agent emits an `agent.custom_tool_use` event, the worker runs the tool inside your sandbox, and it posts a matching `user.custom_tool_result` event back to the session.